The matter-close skill of the litigation-legal plugin, in Anthropic's claude-for-legal repository, loads three files as context, where `[slug]` is the matter's identifier:

- `~/.claude/plugins/config/claude-for-legal/litigation-legal/matters/_log.yaml`, the matter log, used to find the matter's row
- `~/.claude/plugins/config/claude-for-legal/litigation-legal/matters/[slug]/matter.md`, read as a reference for intake context
- `~/.claude/plugins/config/claude-for-legal/litigation-legal/matters/[slug]/history.md`, the target to which the final entry is appended